The Honeycomb connector is a listing in the Claude marketplace, described there with the line "Query and explore observability data and SLOs". Once a user adds it to Claude, Claude can query and explore the observability data held in that user's honeycomb.io account. The data may come from OpenTelemetry or from dozens of other sources, according to the listing.